Priya maintains a billing service and has been refactoring it with Claude Code all afternoon. Midway through, she needs to know which modules still call an old tax function. She would like to hand that question to a helper, let the helper dig on its own, and get back only the answer.

Claude Code subagents do this. A subagent is an isolated assistant to which a task can be delegated. It does its work separately, in a context window of its own (the context window is the material that Claude has in view while it works), and it returns a focused summary. Priya delegates the search to a subagent, the investigation takes place apart from her refactoring conversation, and the summary comes back to her main session, where she continues with the refactor.